**Q: I'm reading deployments with the Anthropic Terraform provider. If a deployment's first user message has a picture in it, where do I see where that picture comes from?**

Look at `items.initial_events.user_message.content.image.source` in the `anthropic_beta_deployments` data source. A deployment's `initial_events` are the events sent to each session immediately after creation, and a `user_message` event holds an array of content blocks. For an image block, the `source` attribute describes the source of the image data. It has three nested attributes, one per kind of origin: `base64`, `file` and `url`. The whole block is read-only, so it reports what the deployment holds. The provider is beta pre-release software, and breaking changes may require updates to your configuration.